**Denying `rm` while keeping Bash**

Suppose an agent built with the TypeScript Agent SDK should keep its shell but be refused `rm` commands. The scoped rule `"Bash(rm *)"` does this: Bash stays usable, and matching calls are denied for the command as written, whichever permission mode is active, even `bypassPermissions`. To take the shell away altogether, write only `"Bash"`, which drops the tool from Claude's context. Either string goes in the `disallowedTools` array of the `query()` options, which is empty unless you set it.

```typescript
options: { disallowedTools: ["Bash"] }
```